**`run_in_background` in Claude Code's Bash tool**

`run_in_background` is a parameter that Claude can set on a call to Claude Code's Bash tool, the built-in tool that executes shell commands. With the value `true`, the command starts as a background task, and Claude continues with other work while it runs. The parameter is meant for long-running processes, with dev servers and watch builds as typical cases.

```
run_in_background: true
```

The `/tasks` command lists the background tasks and lets you stop them.